**`preferredDisplayMode` and an occupied side panel**

Set to `fullscreen` in `_meta.ui` of a `ui://` resource, `preferredDisplayMode` asks Claude to open an MCP App view in the side panel with no click from the user. A view is one rendered instance of the app's UI, and the side panel is the area next to the conversation on the web and in Claude Desktop. When that panel already shows something else, such as a file, an artifact, or a view from another connector, Claude leaves the new view in the conversation.